Wanting a safety copy before a big change, a developer at a furniture-design software firm saves the record for each of the Claude setups used in Slack and labels the folder "full backup".

The label overstates it. In the Claude Tag API these setups are Bundles, and the Bundle object, `beta_claude_tag_bundle` on `beta/organization/claude_tag/bundles`, holds a name, a description, and instructions. It doesn't hold the access that the Bundle grants, so the saved files say nothing about what Claude can reach.

Repository access needs its own read: Get Bundle Repositories returns both the write access list, `repositories`, and the read-only list, `read_only_repositories`. The backup job should save that response beside each Bundle object. The Claude Tag API is a beta, available to Claude Enterprise organizations only.